**Q: I pulled our own plugin's ID and assumed adding it to a Claude Tag Bundle couldn't fail. Did I get the ID from the wrong place?**

Maybe not. For a plugin that your organization published, list plugins with the Plugins API, filter by `owner_type=organization`, and take the plugin's `id`, which starts with `plugin_`. Your Enterprise Admin API key needs the `read:plugins` scope for that lookup.

A correct ID doesn't guarantee success, though. The Claude Tag API (beta, Claude Enterprise organizations only) refuses to add a plugin that doesn't meet the conditions for adding plugins, which are part of the Claude Tag Bundle rules and limits. Check your plugin against those conditions before retrying.